To locate an Access Transparency event from the Compliance API's Activity Feed within the organization's transparency log (the signed, append-only log in beta on Claude Platform), a verifier needs the event's position, counted from zero. Having that number says where to look but does not establish that the event was committed, so an inclusion check is still required every time. The feed carries the number as `transparency_log_leaf_index`.